**Q: A colleague sent me a link to a repo of legal skills. How do I get the Legal Builder Hub to watch it?**

Give the URL to the registry-browser skill in the Legal Builder Hub plugin (anthropics/claude-for-legal). For a registry not yet on the watchlist, the skill tells Claude to take three steps. First, Claude fetches it and validates that it is a skills repo, which means it has `skills/` or `.claude-plugin/`. Second, Claude shows you what is in it. Third, once you confirm, Claude adds it to the watched registries in:

```
~/.claude/plugins/config/claude-for-legal/legal-builder-hub/CLAUDE.md
```

Nothing is written to the watchlist until you give that confirmation.